Claude's token counting endpoint and the Messages API accept nearly the same input: a structured list that can hold system prompts, tools, images and PDFs. The overlap has three gaps, and in each the counting endpoint, `messages/count_tokens`, answers with `invalid_request_error` although the Messages API would accept the input:

- Server tools, meaning every one except the advisor tool (web search, web fetch, code execution and tool search are examples)
- The MCP connector
- `image` or `document` blocks that use a `url` or `file` source